On a Claude Enterprise plan or an eligible Console organization, PingOne can provision users to Claude over SCIM; Team plans do not have this option. Two values from Claude's WorkOS setup flow are needed, the SCIM endpoint URL and the access token. The admin enters them on the Provisioning tab of the Claude application in PingOne after enabling Outbound Provisioning.